A skeptical tech lead will not act on a claim that two settings "look like" they conflict. He asks what evidence comes with each reported problem. The configuration interaction audit in the Claude Security plugin for Claude Code tells Claude never to assert a joint effect from option names, docs, or configuration intent.

Every finding records five things:

1. The exact option names and values, with their source layer.
2. The connecting code verbatim, with file:line.
3. The trace from configuration load through normalization to the decision point that shows the effect.
4. Proof, from the loader's and validator's code, that the configuration is accepted without error, warning, or documented description.
5. The minimal change from the default configuration that realizes it.

With these records, the lead can open the cited lines and follow how his settings produce the effect.